**I assumed I'd need to look up all our exact color values before Claude could make slides that look like ours. Is that right?**

There is a simpler route: upload your company logo when you ask Claude for the presentation deck. Claude can extract the brand colors from the logo and use them so that the slides match your company's visual identity.

Mention the upload in your request so the purpose is clear, with a line such as "use our brand colors from the logo I'm uploading." A JPEG of the logo works for this. In one example sales proposal built from an uploaded logo, Claude made the brand's navy blue the primary color and paired it with a warm teal accent.